# US, EU and UK confusion frameworks compared

Likelihood of confusion is not assessed the same way everywhere. The `/ip-legal:clearance` skill, a first-pass trademark triage in Anthropic's claude-for-legal repository, calls the framework jurisdiction-specific and warns Claude not to apply the wrong one. The table summarizes the skill's account of three systems.

| Jurisdiction | Approach | Authority named |
|---|---|---|
| US (federal circuits) | Multi-factor tests | *du Pont*, *Polaroid*, *Sleekcraft* |
| EU | Global appreciation | Art. 8(1)(b) EUTMR |
| UK | Follows EU global appreciation post-Brexit, with diverging case law | TMA 1994 §5(2) |

**United States.** The three tests differ in forum and length. *In re E. I. du Pont de Nemours & Co.*, 476 F.2d 1357 (C.C.P.A. 1973), has 13 factors and is cited for the TTAB and the Federal Circuit. *Polaroid Corp. v. Polarad Electronics Corp.*, 287 F.2d 492 (2d Cir. 1961), supplies the Second Circuit's 8 factors. *AMF Inc. v. Sleekcraft Boats*, 599 F.2d 341 (9th Cir. 1979), supplies 8 factors for the Ninth Circuit.

**European Union.** Global appreciation means that all relevant factors are assessed holistically through the eyes of the average consumer. The skill lists four key differences from the US approach: phonetic similarity weighs more, translation equivalents are standard, "likelihood of association" reaches beyond source confusion, and the distinctiveness of the earlier mark carries more weight. It also says that the EU's foreign-equivalents doctrine treats a translation as the same mark for confusion purposes, and that phonetic equivalence across scripts is a recognized conflict basis.

**United Kingdom.** Because UK case law is diverging from the EU's, Claude is told to check for UK-specific decisions.